Finding out which current members have enrolled in Claude Academy courses, what their status is, and when they completed a course is now possible for eligible Claude Enterprise organizations through an API. Only courses that count toward the organization are included. Anthropic announced the capability in a Claude changelog entry titled "Admin API now returns Claude Academy enrollments."